# Troubleshooting Claude Code 2.1.333 on a Mac

These entries cover changes and improvements that shipped in Claude Code 2.1.333 on November 30, 2026.

**The sandbox will not start.** macOS can refuse to start Claude Code's sandbox with this message:

```
sandbox_apply: Operation not permitted
```

The release improved the error so that it names the likely cause, which is another sandbox. Check for that first.

**A background session fails at start-up.** Open `daemon.log`. With 2.1.333 it began showing the start of the error, on both macOS and Linux. When macOS refused access to a folder, the failure points you to Privacy & Security.

**A search misses files that you know exist.** Check whether they sit under one of these two folders:

```
~/Library/Containers
~/Library/Group Containers
```

On macOS, 2.1.333 changed Claude's `find` and `grep` to skip both folders when the search starts from a folder above them. Grep and Glob in the desktop app's Code tab skip them under the same condition. A search from your home folder is one such case.

**The Bash edit diff stopped appearing in a very large git repository.** This entry is not tied to macOS. The release improved how long Bash commands wait for the Bash edit diff in very large git repositories. After 8 failed tries with no quick success, Claude Code stops trying in that repository for the session.